**Where the token numbers for a budget should come from**

An agentic Claude app may take several turns per input, retry failed calls, run with particular mode flags and hit a warm or cold cache. All of this shapes what an eval costs. A median over the dataset or a survey of old logs misses these effects and is routinely wrong by a factor of two to four. The one valid basis is measurement of the eval itself: the actual `usage` from its pilot run.